**Thinking options on Claude Mythos Preview, value by value**

Claude Mythos Preview is a model with thinking always on, and it treats the Claude API `thinking` field in three ways:

- Not specified: thinking defaults to adaptive mode.
- `{"type": "enabled", "budget_tokens": N}`: extended thinking is accepted. No other always-on model takes it.
- `{"type": "disabled"}`: a 400 `invalid_request_error` is returned.

To resolve that 400, omit the field, as on other always-on models.